**Q: Is there a way to get the agent to catch its own mistakes while it follows my Agent Skill, before it moves to the next part of the job?**

Yes, the pattern is called a validation loop. The skill instructs the agent to validate its own work before moving on, in a cycle of four parts: do the work, run a validator, fix any issues it finds, and repeat until validation passes. The validator can take one of three forms: a script, a reference checklist, or a self-check. A single check at the end is not the full pattern, because the agent is told to validate again after each round of fixes and to continue only once the work passes.